On a freshly set up workstation, a graduate student asks Claude Code to read pages 40 through 55 of a long thesis PDF. The read fails:

```text
pdftoppm is not installed. Install poppler-utils (e.g. `brew install poppler` or `apt-get install poppler-utils`) to enable PDF page rendering.
```

The message concerns her machine, not the thesis. When Claude reads a page range from a PDF with the Read tool, Claude Code renders the pages using a program called `pdftoppm`, and her computer doesn't have it.

She installs poppler-utils with whichever command in the message suits her system:

```bash
brew install poppler
```

```bash
apt-get install poppler-utils
```

On other platforms, she would install a poppler build that puts `pdftoppm` on her `PATH`. Then she asks for the page range again.